Batching, the Claude API's asynchronous way of submitting requests, removes 50% from the price of every token in a request. For unattended agent work it ranks directly behind prompt caching among the free cost levers, which are the changes that lower spend without lowering output quality. Scheduled jobs, backfills and evaluation runs are the typical candidates. The discount comes with limits: results arrive asynchronously within 24 hours, each request is single-shot with no tool loop partway through, and Managed Agents sessions cannot use it.